The NIH/FDA clinical trial protocol template in the clinical-trial-protocol skill, part of Anthropic's healthcare repository, characterizes clinical monitoring activities by type, frequency and extent. For type, its examples are on-site and centralized monitoring. For frequency, it contrasts early monitoring, for initial assessment and training, with monitoring throughout the study. For extent, it contrasts comprehensive review, meaning 100% data verification, with targeted or random review of certain data, meaning less than 100% data verification.